A general counsel at a hotel group is preparing to brief the CFO on a cease-and-desist letter. The summary in front of her labels the claim "weak," and she considers presenting that word as the company's legal view.

The label came from `demand-received`, a skill in the litigation-legal plugin of Anthropic's claude-for-legal repository that triages inbound demand letters. The skill does not decide merit definitively. Its triage rating, one of substantial, debatable, weak or frivolous, is a read for triage, meant to support counsel's decision on how to route the demand. The triage document marks it this way:

```
[SME VERIFY: counsel to confirm before relying on this]
```

According to the skill, a formal merit opinion "lives with outside counsel or more thorough analysis." If the general counsel needs a formal opinion for the CFO, she gets it from outside counsel or deeper analysis.